**How to cut a report part: the six steps of `condense_part.md`**

The Clinical Trial Forecast skill, in the anthropics/life-sciences repository, gives Claude an ordered procedure for bringing a report part under its word ceiling. A load-bearing step is one whose parameters top the prompt's ranking of the forecast's uncertainty.

1. **Keep.** Preserve the substance of the headline numbers and their intervals, tables and figures grounding load-bearing steps, those steps' "Anchored on / Model choice / Why not / Swing" bullets, any closing "What the model says" bullets, and all appendix equations.
2. **Merge.** Collect each stage or subsection that shifts the estimate by under about 2 percentage points into one short subsection, "Stages that are not drivers". It has 3 to 5 bullets, with one sentence per stage stating value and swing.
3. **Delete.** Remove restatements, background a specialist knows, throat-clearing, meta-commentary, captions longer than one sentence and figures repeating another figure's takeaway. Of duplicated tables, keep the most complete. When dropping rows that carry no weight, write "n further trials, listed in the parameter page".
4. **Compress.** Turn prose into bullets, each one full sentence of 18 to 30 words, with numbers keeping their conditions and citations. Avoid fragments and parenthetical number stacks. Give every item its own line and leave a blank line before the list, since an inline " - item - item" run does not render.
5. **Treat a Summary differently.** Cut only whole bullets or sentences of lower load, and leave the surviving sentences at full length.
6. **Trim.** If the part remains too long, shorten the remaining subsections in proportion to their load, never the headline table.